Returning several citable documents from a custom tool in Python means handing over a plain list of them as the tool result's `content`. Each list item is a `SearchResultBlockParam` built from `TextBlockParam` text, the wrapper is a `ToolResultBlockParam`, and the conversation is typed as `list[MessageParam]`. All four are imported from `anthropic.types` in the Anthropic Python SDK. Below, `hits` is the list and `tool_use` is Claude's call.

```python
from anthropic.types import (
    MessageParam,
    TextBlockParam,
    SearchResultBlockParam,
    ToolResultBlockParam,
)

tool_reply = ToolResultBlockParam(
    type="tool_result",
    tool_use_id=tool_use.id,
    content=hits,
)
```